After a config cleanup, every request from an astronomy club's observing-planner app was rejected over an unknown `display` value. The model was still Claude Opus 5.5, and this part of the request body had not been touched:

```json
{
  "thinking": { "display": "updates" }
}
```

The cleanup had removed a beta value. Setting `thinking.display: "updates"` requires the beta `thinking-display-updates-2026-08-18`, and without it `"updates"` is rejected as an unknown `display` value. Restoring the beta, passed in the way the platform expects, fixes the app.

This setting is in beta on the Claude API, Claude Platform on AWS, Amazon Bedrock, Vertex AI and Microsoft Foundry. The supported models are Claude Fable 5.2, Mythos 5.2, Fable 5.1, Mythos 5.1, Fable 5, Opus 5.6, Opus 5.5, Sonnet 5.6 and Sonnet 5.5 (with adaptive thinking).